**One level, three roles: `xhigh` effort compared across models**

In the Claude Messages API, `output_config.effort` sets how many tokens a response may draw on, and `xhigh` sits between `high` and `max`. Its place in a developer's plan differs by model.

On **Claude Opus 4.7**, `xhigh` is where coding and agentic work begins. It is also the starting point for exploratory tasks, including knowledge-base search, detailed web search and repeated tool calling. Token usage runs meaningfully above `high`. At `xhigh` or `max`, a large `max_tokens` leaves the model room to think and act across subagents and tool calls, and 64k tokens is a reasonable first value to tune.

On **Claude Sonnet 5**, `xhigh` is an escalation for the hardest coding and agentic tasks. Ordinary complex reasoning, coding and agentic work, where quality matters more than speed or cost, stays at `high`. Above it, `max` serves tasks that need the highest capability whatever the token spending. At the other end, `low` fits high-volume or latency-sensitive chat and non-coding uses.

On **Claude Sonnet 5.5**, `xhigh` has to earn its place. The model supports all five levels, but `xhigh` and `max` are for cases where evals show better quality. Work that is neither agentic nor latency-sensitive starts at `high`, and chat starts at `medium` or `low`. A restriction comes with the top levels: `thinking: {"type": "between_tools"}`, the setting that makes this model respond without thinking first (used in place of `"disabled"`), works only at `low`, `medium` and `high`. At `xhigh` or `max` it produces a 400 error, as it does when a per-message `output_config.effort` changes the level. Adaptive thinking, the default, covers those cases.